**First time handling live previews in Claude Managed Agents. What are my options for turning the fragments into displayable text?**

You have two. Every SDK that supports event deltas (beta) ships an accumulator helper that does the `index` bookkeeping, where the index (`Index` in C# and Go) identifies the content block a fragment extends. In the Python SDK the helper is `accumulate_managed_agents_event`:

```python
preview = accumulate_managed_agents_event(previews.get(event.event_id), event)
```

With the Python helper, you maintain the `previews` map by event ID yourself.

The alternative is the manual pattern: hold preview text in a temporary map keyed by `(event_id, index)`, and reconcile it with the buffered event for each model request. It works in every language, you apply it to the generated event types, and it suits cases that call for custom bookkeeping.